**The least effort needed to start caching Claude prompts**

One extra field in the request body is enough to start caching prompts on any active Claude model. Placing `"cache_control": {"type": "ephemeral"}` at the top level of a Messages API request turns on what is called automatic caching. The alternative attaches the same object to one or more individual content blocks, as in this system prompt block, and goes by the name explicit cache breakpoints:

```python
system=[
    {
        "type": "text",
        "text": "You are a helpful research assistant.",
        "cache_control": {"type": "ephemeral"},
    }
]
```